An open-source maintainer starts each long Claude Code session by typing `don't push until I've reviewed`, and she treats that sentence as her safeguard for the rest of the day.

It does have an effect. In auto mode, where a classifier model checks actions before they run, the classifier treats a sentence like that as a block signal. It has two weaknesses, though. The classifier is still a model reading the transcript, and the sentence can get lost when Claude Code compacts the growing conversation.

Anything that matters belongs in a deny rule, which Claude Code applies itself and which holds in every permission mode, including auto. She can put this in `.claude/settings.local.json` so it applies only to her:

```json
{
  "permissions": {
    "deny": ["Bash(git push *)"]
  }
}
```